**Q: plugin-dev 0.1.1 vs 0.1.2: what changed?**

Version 0.1.1 of plugin-dev, the Plugin Development Toolkit for Claude Code, was the initial release. It came with seven skills and three validation agents. The README's entry for version 0.1.2 lists one change: "Two MCP reference examples now run a bundled server instead of an npm package". MCP stands for Model Context Protocol, whose server integration is one of the topics the toolkit covers. The seven skills named in the README are hook-development, mcp-integration, plugin-structure, plugin-settings, command-development, agent-development and skill-development.